**`/plugin list` in Claude Code**

`/plugin list`, alias `ls`, prints your marketplace-installed plugins inline in an interactive Claude Code terminal session. Each one appears with its version, scope, and status.

```text
/plugin list [--enabled|--disabled]
```

Adding `--enabled` or `--disabled` narrows the output to plugins in that state. When a plugin's enable state hasn't been applied yet, its entry is marked `run /reload-plugins to apply`. `/reload-plugins` applies pending plugin changes to the running session without a restart.